**Last two steps of the cowork-plugin-customizer MCP workflow**

The cowork-plugin-customizer skill in Anthropic's anthropics/knowledge-work-plugins repository ends its MCP workflow with steps 5 and 6. Step 5, "Connect if needed", tells Claude to call `suggest_connectors`, the tool that displays Connect buttons, if the chosen MCP is not connected. Step 6, "Update MCP config", tells Claude to add configuration to the plugin using the `url` from the results of `search_mcp_registry`, the tool that searches the MCP directory.